`listen.trusted_proxies` in Claude apps gateway's `gateway.yaml` lists the front end's source ranges, plus the front end's own IP address if it is a load balancer or an Ingress. The gateway honors `X-Forwarded-For` only when the TCP peer appears in this list. It then walks the chain past trusted hops to find the developer's IP, which audit events and per-IP sign-in rate limits use. For an internal Application Load Balancer in front of Cloud Run, the value is:

```yaml
listen:
  trusted_proxies: [169.254.0.0/16, <your-proxy-only-subnet-cidr>, <your-load-balancer-ip>]
```